**Quick click path for a Compliance Access Key?**

*Compliance API is enabled and I'm the primary owner of our Claude Enterprise org. Just need the clicks and any gotchas.*

1. Open claude.ai/admin-settings/api-access (**API** under **Organization settings**) and find the **Keys** section.
2. Click **Create key** and give the key a name.
3. Select one or more scopes.
4. Click **Create**.

The main gotcha comes right after the last click. The full secret, which starts with `sk-ant-api01-`, is displayed only once, so have your secrets manager open and copy it in immediately. Never place it in source control or SIEM forwarder configuration. Choose scopes carefully too, since they are immutable after creation.